Connecting business systems that could not work together before is what allowed TELUS team members to build their own AI solutions, since the integration effort would otherwise have ruled them out. Claude makes those connections through a protocol that TELUS Distinguished Engineer Justin Watts ranked as the most transformative technology to affect the company in decades. Anthropic's TELUS customer story names it as the Model Context Protocol, or MCP.